The skills list is the starting point for finding, turning on, and using skills, which are directories of instructions, scripts, and resources that Claude loads for specific tasks. In claude.ai, the list is at claude.ai/customize/skills/yours. In the Claude desktop app, select Customize in the sidebar and then Skills, or select Plugins if the sidebar shows that instead. Skills are available on Free, Pro, Max, Ultra, Team, and Enterprise plans when Code execution and file creation is on.